**Nervous about my first Claude Tag domain update. The body has methods but no hosts. Am I about to wipe out `status.example.com`?**

No, the hosts survive. A domain entry (a Bundle's rule that allows or blocks hosts) is updated partially in the beta Claude Tag API for Claude Enterprise organizations: any field missing from the request keeps its stored value. In Python:

```python
client = anthropic.Anthropic()

domain = client.beta.organization.claude_tag.bundles.domains.update(
    "apr_01Tk7mWb4XcQ9dF2yLs8Vn3e",
    bundle_id="capp_011CZkZjLP1cWxj5EtMmdgbq",
    match={"methods": ["GET", "HEAD", "OPTIONS", "POST"]},
)

print(domain.id, domain.match.hosts)
```

The hosts printed are the ones that the entry already had, and the `apr_` ID is the same one that you sent. The methods list is different: since you included it, it replaces the stored list in full.